Short-term API keys on Claude Platform on AWS are time-limited bearer tokens made from AWS credentials, and they suit one architecture: the process making API calls is separate from the process that holds the AWS credentials. They are usually not the simpler choice for a single process. Any process able to generate the token locally already has credentials for AWS Signature Version 4 (SigV4) request signing and can authenticate that way.